**Keeping an MCP webhook position fresh when no events arrive**

A long stretch without webhook POSTs could leave a client holding a position older than the upstream system retains. The Model Context Protocol Events extension (SEP-3415, Final, created 2026-10-05) prevents this by returning an updated position with each subscribe or refresh. Saving it is safe even while deliveries are in flight, because it only covers events already acknowledged or abandoned. Event types lacking replay return `null` there. This watermark is the `cursor` field of the `events/subscribe` response.